The `transparency_log_leaf_index` field ties an Access Transparency event to the organization's transparency log (beta), an append-only, signed record that can be verified independently of Anthropic's serving systems. On an `anthropic_access` activity from the Compliance API Activity Feed, it holds an integer giving the event's position in that log, counted from zero. An event that has a leaf always carries the field, and an event without one omits it.

```json
{
  "type": "anthropic_access",
  "transparency_log_leaf_index": 41
}
```